A developer budgeting for a deep, multi-agent review of a branch or pull request in Claude Code should expect roughly $5 to $25 for each paid run, with the amount depending on how large the change is. The figure can be checked ahead of time, since the launch dialog shows an estimate that the charge matches. This range applies after any free runs, and it is the typical price of ultrareview (`/code-review ultra`), a research preview feature whose pricing may change.